The gap between 1.39 consultations requested per attempt and 1.35 received shows that a working model's call to a second model sometimes goes unanswered. When Anthropic scored its internal agentic-coding benchmark, attempts with timed-out consults stayed in the results. It re-ran 279 attempts in which load caused the advisor to be turned away. These counts describe the pairing of Claude Opus 5.5 as executor with Claude Fable 5.1 as advisor.